A mod in a `--plugin-dir` directory picks up changes to its code only during interactive terminal sessions of Claude Code by default. One in a skills directory has wider coverage: it reloads in any session taking more than one prompt, even a non-interactive one. An environment variable in v2.1.287 and newer adjusts both cases, with `1` extending the skills-directory behavior to `--plugin-dir` mods and `0` disabling reloads for all mods. Its name is `CLAUDE_CODE_PLUGIN_DIR_WATCH`.

```json
{
  "env": {
    "CLAUDE_CODE_PLUGIN_DIR_WATCH": "0"
  }
}
```